To prevent an unwanted behavior in a Claude Code session, a user can set up a custom hook, and Anthropic publishes a plugin that creates such hooks. Input comes from either of two places: an explicit instruction naming the behavior, or an analysis of patterns in the conversation. That plugin is called hookify, and its files sit at `plugins/hookify` in the claude-plugins-official repository on GitHub.